**`permissionMode` (TypeScript Agent SDK)**

`permissionMode` sets the permission mode for a session started with `query()` in the TypeScript Agent SDK. Its type is `PermissionMode` and the property defaults to `undefined`. Omitting it does not always produce the same result, because something else, such as a `permissions.defaultMode` setting, can set the mode. If nothing does, the session starts in `default`. This example selects plan mode.

```typescript
const options = { permissionMode: "plan" };
```